# Design note: a research agent on the TypeScript Agent SDK

**Goal.** The agent gathers material on a topic from the web and saves a summary in a local `notes` folder. Four built-in tools of the TypeScript Agent SDK cover the flow.

**Finding pages.** `WebSearch` searches the web and returns formatted results. It needs a `query` string, and two optional string arrays, `allowed_domains` and `blocked_domains`, carry domain lists.

**Reading pages.** `WebFetch` retrieves the content at a URL and processes it with an AI model, so its input requires a `prompt` as well as a `url`. For a long page, Claude sets `offset`, a count of characters to skip from the start, and keeps reading from there. Because `offset` requires Agent SDK v0.3.290 or later, that release is the project's minimum version.

```typescript
type WebSearchInput = {
  query: string;
  allowed_domains?: string[];
  blocked_domains?: string[];
};

type WebFetchInput = {
  url: string;
  prompt: string;
  offset?: number;
};
```

**Checking existing notes.** `Glob` matches files by pattern, quickly and at any codebase size. Its `GlobInput` type has a required `pattern` and an optional `path`. An input such as `{ "pattern": "*.md", "path": "notes" }` shows which summaries are already there.

**Saving the result.** `Write` takes the two required strings of `FileWriteInput`, `file_path` and `content`, and writes the file to the local filesystem.

**Risk.** `Write` overwrites a file that already exists, so reusing a path replaces an earlier summary. The agent's prompt therefore tells it to run the `Glob` check first and choose an unused file name.